Claude Desktop's renamed-folder prompt, which on macOS 14 or later asks whether to keep a renamed or moved folder connected, isn't shown while Claude is running a scheduled task. It also isn't shown when your organization deploys Claude Desktop with its own model provider and doesn't host sessions on its own servers. In both situations Claude can't reach the folder. Connect it to the session from its new location to use it again.